**Research: how configuration affects it**

**Research**, the **+** menu option in Claude Desktop on third-party platforms (3P) that has Claude search and write a report with sources, has no configuration key of its own. What it can reach depends on web search. If an admin turns off web search, or the inference provider has none and the admin configures none, Claude searches only the user's connectors. In that situation, the menu doesn't offer **Research** to a user who has no connector.